# Scenario: a business with both QuickBooks and Xero connected

Consider an owner who has connected QuickBooks and Xero to Anthropic's Small Business plugin and asks Claude to prepare the month-end close. The plugin's month-end-prep skill gives neither product priority. It treats MYOB, NetSuite, QuickBooks, Xero and Zoho Books as peers, and whichever is connected runs the close through the same sequence to the same close packet, the document forwarded to accountants and lenders.

**First,** Claude is to ask which ledger holds the books being closed. Suppose the owner answers QuickBooks.

**Next,** QuickBooks is named in the packet as the source of record. It supplies the profit and loss statement (P&L) and the transaction list, as mapped in the file quickbooks-reconcile.md. Every total and the reconciliation itself run against it.

**Then** Xero is read as well, for anything that it uniquely holds. Xero supplies a P&L, bills, invoices and a bank-transaction queue, mapped in xero-reconcile.md. The skill's own examples of such unique holdings are a bank feed that the first ledger lacks and a bill register.

**Throughout,** no figure is summed across the two ledgers and the reconciliation is never run against both, because doing so double-counts. Each of these ledgers supplies a P&L, and only the named ledger's figures feed the totals.

Had the owner answered Xero, the roles would swap: Xero would be the named ledger and QuickBooks would be read only for what it alone holds. The skill sums up the rule as "read both, total from one."